`--help` works at two levels for the Claude Code `claude plugin` shell command. Placed directly after `claude plugin`, it lists the plugin subcommands that your installed version of Claude Code has. Placed after a subcommand name, it prints the full option list for that one subcommand.

```bash
claude plugin --help
claude plugin install --help
```

The first line shows the available subcommands, and the second shows every option that `install` supports in your version.